**Our team reviews pipeline in a very specific format, and I'd hate to re-explain it to Claude every Monday. Does the Claap plugin help with that?**

It does, through saved views. With the Claap plugin from the Claude marketplace, Claude can pull a view already saved in Claap, and the listing names MEDDIC, SPICED and objection trackers as examples. The point of pulling a saved view is that the answer comes back in the shape the sales team already works in. For more direct pipeline questions, Claude can also query deals, companies and contacts together with their CRM fields.